**We use Claude through a third-party coding assistant. Is that alone enough reason to take the vendor-link route for EFS?**

Using a vendor's product isn't enough by itself. Anthropic's vendor-link application is for a company whose software vendor, such as the maker of a coding assistant or customer support tool, has asked it to apply for zero data retention or Enterprise Frontier Safeguards (EFS, currently in beta). Without that request, use the standard "Apply for Enterprise Frontier Safeguards" process.

Check one more thing before you fill anything in. A company that Anthropic has approved already doesn't submit a second application. It links its organization through the vendor's link, skips the application, and goes straight to finishing setup.